A self-hosted sandbox in Claude Managed Agents (beta) moves tool execution onto your own infrastructure while Claude stays on Anthropic's side. Claude determines which tool to call next. A worker, which is a program that you run, carries out the agent's bash and file tool calls on your machines and sends each result back. The worker can serve custom tools as well.